# Why adoption charts step upward in mid-November 2026

A chart built on the Claude Enterprise Analytics API may show jumps on November 17, 19 and 20, 2026 that do not come from any change in member behavior. Three undercount fixes each began at their own UTC date, and none recounted earlier days, so the days on either side of a boundary follow different counting.

**November 17: web searches.** In the List User Activity endpoint, the top-level `web_search_count` had missed some of the search tools that Claude uses in chats. The fix was live on November 23, 2026, and the count can be higher. Chat and Cowork unified accounts for most of the added searches.

**November 19: connector users.** The Get Connector Usage endpoint had dropped users from `individual_auth_distinct_user_count` and `managed_auth_distinct_user_count` in chats reached by the session counting change, a new rule for when a chat counts as a session. This fix was also live on November 23. For most organizations, the two fields include most of the missing users, and a former `null` can become a number.

**November 20: project chats.** Get Chat Project Usage had skipped some messages in project chats, such as those sent after a chat moved into a Cowork cloud session. Anthropic announced on November 23 that a fix would go live on November 24 and count most of them. `message_count`, `distinct_conversation_count` and `distinct_user_count` can rise, and additional projects can show up.

Each fix reached back a few days before it went live, so numbers already pulled for dates on or after a boundary can differ when requested again.